**Queue dispositions and disposition sets in the Zoom Contact Center API**

A queue's `dispositions` path lists (GET) and assigns (POST) individual dispositions, and the nested `dispositions/sets` path does the same for disposition sets. Unassigning either kind uses DELETE with the item's ID appended, `{dispositionId}` for a disposition and `{dispositionSetId}` for a set. These are Zoom Contact Center API operations under the Queues tag.

```
GET    /contact_center/queues/{queueId}/dispositions
POST   /contact_center/queues/{queueId}/dispositions
DELETE /contact_center/queues/{queueId}/dispositions/{dispositionId}
GET    /contact_center/queues/{queueId}/dispositions/sets
POST   /contact_center/queues/{queueId}/dispositions/sets
DELETE /contact_center/queues/{queueId}/dispositions/sets/{dispositionSetId}
```